**I like labeling tasks "Scaffolded," "Guided" and "Independent" so students can see the release of responsibility. Will the Claude for Teachers differentiation skill do that on the below-level worksheet?**

It is instructed not to. The `k12-lesson-differentiation` skill in Anthropic's `anthropics/k12-teacher-skills` repository names that exact pattern, "Task 1 (Scaffolded) / Task 2 (Guided) / Task 3 (Independent)", as something to avoid on below-tier student documents, the versions written for students below proficiency level. Its stated reason is that a student who sees those labels knows they are on the easier version. The skill has Claude number the tasks without scaffold-level labels instead. The supports themselves can still be printed as part of each task's layout, but the task headings don't say how much help each one carries.